**Sessions that the `/resume` list leaves out**

The `/resume` list in a Claude Desktop SSH remote session doesn't show every session saved on the host. A session can be missing because Claude Desktop already has it for this host, either in the sidebar or archived. It can also be missing because a program started it, for example with `claude -p`. Check both causes when the list is empty or lacks an expected session.